`issuer` and `urls` are the two required fields of every entry in `agent_identity.wag.authorization_servers`, the list of OAuth authorization servers that a self-hosted Claude Managed Agents server uses for workload authorization grants. `issuer` holds the exact issuer URL found in the authorization server's metadata. `urls` holds the URL prefixes of the MCP servers that this authorization server protects. Each prefix matches whole path segments, and only on the same scheme, host and port. A prefix written with no path covers every path.